**Where does asset-comps put findings like unmet need or why a drug failed?**

Those go in the `landscape` list of `findings.json`, the Phase 2 research file of the asset-comps skill in Anthropic's anthropics/life-sciences repository. Every entry states one claim and files it under one of four topics: `soc_outcomes`, `unmet_need`, `combinations` or `failure_reason`. A claim is backed by three more fields, which give a URL, the type of source and a verbatim quote. The list is a top-level part of the file, separate from `subject_asset` and `competitors`. One entry has this shape:

```json
{
  "topic": "[soc_outcomes|unmet_need|combinations|failure_reason]",
  "claim": "[finding]",
  "source_url": "[URL]",
  "source_type": "[type]",
  "quote": "[verbatim]"
}
```